While exploring the Anthropic Python SDK in an editor, a developer may see autocomplete offer names that begin with an underscore and wonder which of them are meant for use. The default answer is that they are private, whether they are properties, methods or modules, and only documentation saying otherwise changes that. One name that is documented as public is the property holding a request's ID, `_request_id`.